**Q: Xero, quarterly mode, tax-season-organizer skill: which tool and what date range?**

The tool is `get_profit_and_loss`. In Anthropic's small-business plugin, the tax-season-organizer skill tells Claude to request Xero's profit and loss report starting January 1 and ending on the last day of the most recently completed quarter. From that report Claude captures three figures: total income, total expenses and net profit, which match what the QuickBooks path collects.

One warning in the skill's Connector Query Guide applies here in bold: each Xero tool name used for quarterly mode should be confirmed before the first live run. That covers `get_profit_and_loss` along with `get_organisation_info` and `get_organisation_financial_year`.